# How to Read a Model Context Protocol Version

The Model Context Protocol (MCP) names its versions with date strings. An identifier has the form `YYYY-MM-DD`, and the date in it is the last date on which backwards incompatible changes were made to the protocol. The current version is `2026-07-28`, so July 28, 2026 is the most recent point at which such a change entered that revision.

A reader should not take the date as the day the specification was last edited. When MCP is updated in a way that keeps backwards compatibility, the version identifier stays as it is. This rule lets the protocol improve in increments while clients and servers continue to interoperate.

Each revision of the specification can also carry one of three labels, which tell an implementer how far to rely on it:

| Label | Meaning | Can the text still change? |
|---|---|---|
| Draft | A specification in progress, not yet ready for consumption | It is still being worked on |
| Current | The current protocol version, ready for use | It may receive backwards compatible changes |
| Final | A past, complete specification | It will not be changed |

The label and the identifier work together. Because `2026-07-28` is the Current revision, it is ready for use and may keep receiving compatible changes, and those changes leave the string `2026-07-28` untouched. A Final revision is fixed in both its name and its content. A developer who wants something ready to build on today looks for the Current revision and leaves a Draft alone, since a Draft is not yet ready for consumption.